A developer maintains a recipe-planning app and changes only the model name in her Messages API calls to `claude-sonnet-5-6`. Several calls start failing with 400 errors, and she wants one list to audit them against.

A request to Claude Sonnet 5.6 can return a 400 error if it breaks any of five rules:

1. **Thinking:** omit `thinking` or set its type to `"adaptive"`, the mode in which the model decides when and how much to think.
2. **Earlier turns:** when thinking blocks are sent back, everything before them stays unchanged.
3. **Tool choice:** use `auto` or `none`.
4. **Sampling parameters:** omit `temperature`, `top_p`, and `top_k`.
5. **Prefill:** don't end `messages` with a prefilled assistant turn.

She checks each failing call against all five, since a call that fixes one rule can still break another.